`data-consolidate` holds a place in two of the skill chains, or ordered sequences of skills, in Anthropic's Claude for Manufacturing plugin. In Chain 1, "RFQ to quote" (RFQ stands for request for quote), it is step 2, coming after `customer-inquiry-intake` and before `quote-build`. In Chain 3, "Morning plant pulse", it is step 1 and feeds `daily-production-report`. In both chains its job is to join the plant's data into one dataset.